Updating every service to a new lint config is one goal spread over many repositories, and Claude can tackle it with a separate thread and a separate pull request for each repository. The test for this setup is whether the goal lasts longer than a single session and continues to generate tasks. Work that passes that test justifies creating a project in Claude Code Projects (public beta; Pro, Max, Ultra, Team, and Enterprise).